**Q: I'd like to build a little assistant on the Claude API that sets reminders for me. Is a single "set reminder" tool enough, or should I plan for more?**

The Python reminder system in the Claude Academy course "Building with the Claude API" uses three tools, meaning functions in your code that Claude can ask to run. Each covers a separate need:

- `get_current_datetime` exists because Claude needs to know the current date and time.
- `add_duration_to_datetime` handles date arithmetic, since the course notes that Claude isn't perfect at date and time addition.
- `set_reminder` provides the way to set the reminder itself.

If you follow the course, `add_duration_to_datetime` and `set_reminder` are provided along with their schemas, so the remaining work is connecting them to your conversation code.